You asked Claude Code to open a pull request, and the work is still uncommitted or unpushed. The reply explains the cause, and it can open in five ways:

- `Nothing committed or pushed`
- `Nothing pushed`
- `I didn't push anything`
- `There is no pull request to watch`
- `This branch has no open pull request`

These come from the `/ship` command, which in certain cases hands the commit or the push back to you. Once you've handled the stated cause, repeat `/ship` and keep its arguments unchanged.